A co-teacher planning a fifth-grade lesson sees that it asks students to read a passage, learn new words and write a response. She is tempted to cut the writing for the group that is behind so they can finish on time.

Rule R2, standard and strand scope preservation, in the English language arts (ELA) reference of Anthropic's `k12-lesson-differentiation` skill directs Claude away from that cut. It says: "Every tier addresses the original standard. Every learning component stays in play across all tiers."

The reference explains that ELA lessons commonly interweave several literacy strands, namely reading comprehension, vocabulary and writing, within a single lesson, and that differentiation must address each strand present. For below-level students, a strand is scaffolded, meaning given added supports, instead of being dropped. In her lesson, the writing stays for every group.